# Five wrong assumptions about the message thread helper

Anthropic's SDKs include a helper for message threads, the beta Messages API feature (`message-threads-2026-08-12`) that lets a request carry only the messages since the previous response. These beliefs about it lead to bugs.

**"A fork stays linked to its parent."** `thread.fork()` copies the conversation, fields and request options without contacting the API. Its first turn creates a separate thread with the full conversation, and the two are independent afterward.

**"I can fork from turn two to go back in time."** A fork starts from the whole conversation every time. Rolling back means taking `thread.params`, cutting `messages` to remove the later turns, and creating a new helper from the result.

**"The helper always cleans up old cache breakpoints."** It leaves out earlier turns' `cache_control` breakpoints in the first turn of a fork. A thread started from the params sends each message exactly as given, old breakpoints included, and the total must stay within the limit of 4.

**"Once the text looks complete, I can stop reading the stream."** The response to `thread.stream(...)` is recorded only at `message_stop`, so read to the end. C# developers should also know that `thread.SendStreaming(...)` sends nothing until reading begins.

**"Each turn can ask for a different output format."** Structured output is configured when the helper is created and stays that way for the thread. Python and TypeScript fetch the parsed result with `thread.parse(...)`. Ruby passes `output_config: {format: MyModel}` to `thread(...)` and then reads `reply.parsed_output`.